Claude Cowork is an Anthropic product that gives Claude access to a user's local files and lets it complete tasks autonomously. Anthropic describes what it offers as agentic capabilities for non-technical knowledge work. Airtree, a venture capital firm backing founders in Australia and New Zealand, is one customer that rolled Cowork out across its teams.